**Q: Our firm runs on Orion and Wealthbox. Am I right that the Claude for Financial Advisors plugin connects to both?**

Yes, both appear among the connectors that Anthropic names for Claude for Financial Advisors, its plugin that pairs advisor skills with connectors to outside services. Those connectors reach portfolio platforms, CRMs, and planning tools. Anthropic names eight of them: BlackRock, Addepar, Envestnet, iCapital, Orion, Wealthbox, Wealth.com, and Zocks. The announcement introduces these names with the word "including," and it describes the connectors as new. A firm that uses Orion and Wealthbox will find each of them on that list.